**What an archived `wag` credential no longer shows**

An archived `wag` credential in a Claude Managed Agents vault has no value for `scope`, `aud_tenant` or `issuer`, which the C# and Go SDKs name `Scope`, `AudTenant` and `Issuer`. This matters for workload authorization grants (beta) because archiving is one route to replacing a credential whose `auth` fields need to change. Record the credential's current values while it is still active, before you archive it.